The grant-rfp-writer skill in Anthropic's Small Business plugin places the decision to bid or not bid ahead of all writing. Its go/no-go reference explains why: it regards writing a response the organization is disqualified from as the most common and most expensive failure in bid work, and the rejection arrives without the response ever being scored. The reference states that "A fast, well-reasoned no is the product" and credits that quick no with making 50 bids a week possible. In its words, "The filter is the skill; the writing is the easy part."